**`invalid_request_error` and extended thinking**

`invalid_request_error`, returned with status 400, is the type that the Claude API uses for the following extended thinking (`budget_tokens`) errors:

- extended thinking not supported by the model
- budget not less than `max_tokens`, when interleaving isn't in effect
- budget under the minimum of 1,024
- budget larger than the context window, with the interleaved thinking beta
- forced tool use through `tool_choice`

The message text tells which of the five occurred.